**Browser rules in the webapp-testing skill**

Anthropic's webapp-testing skill gives Claude three rules about the browser in its Playwright scripts. Chromium is always launched in headless mode. Synchronous scripts use `sync_playwright()`. The browser is always closed when the work is done. All three are visible in the outline of the skill's example script:

```python
from playwright.sync_api import sync_playwright

with sync_playwright() as p:
    browser = p.chromium.launch(headless=True)
    # ... your automation logic
    browser.close()
```